**Q: Before PHI goes through a new Claude API feature, my check is to send a test request and glance at the ZDR column. Enough?**

Neither step answers the question you care about, which is whether your Business Associate Agreement (BAA) covers the feature. Eligibility for zero data retention (ZDR) and BAA coverage are separate things, so the ZDR column can say "Yes" for a feature your BAA leaves out. A ZDR arrangement also doesn't block such a feature, which means your test request can succeed without proving coverage.

Before sending protected health information (PHI), look the feature up in the HIPAA Implementation Guide at trust.anthropic.com/resources, and don't stop at the eligibility tables. Your signed BAA is the official source of truth for which features are covered.